The **User profiles** page in the Claude Console is where you copy the ID of a whole-application user profile for Enterprise Frontier Safeguards (EFS) on Claude Platform. This applies when your application has no approved user profile and the Console asked about your end users. Answering **No** with EFS selected creates or selects the user profile, which is marked as non-promptable. After copying the ID, wait for Anthropic's approval of the profile.